**Q: Claude Tag Activity page: what's on it, who gets it?**

The **Activity** page is part of the admin settings for Claude Tag, Anthropic's Claude inside Slack, and it is available to organization Owners. It lists three things: scheduled work, memory files, and network events.

Despite the name, it isn't a conversation log. The individual messages people send Claude don't appear there, and no other page in Slack or in Claude Tag admin settings shows them to admins either. Spend lives on a separate page, https://claude.ai/analytics/claude-tag, which reports it by channel and by kind of work.